**Q: There's a span called `answer_question` at the top of a Messages tool runner trace I'm studying. Does Anthropic generate that one?**

No, application code creates it. An OpenTelemetry trace of an app that uses the Messages tool runner (the Anthropic SDK helper that runs your tools and returns their results to Claude) mixes spans from three emitters:

- **Your code** starts its own span, such as `answer_question`, and calls the tool runner inside it.
- **The Anthropic SDK** emits `anthropic.messages.tool_runner`, `anthropic.custom_tool_use`, and the client span of each request. You get these only after setting up SDK tracing.
- **The Claude API** emits each request's server span and everything nested below it, including model requests and the tools that the API runs.

Setting up both SDK tracing and API tracing puts a request's SDK and API spans in one trace.